**Does a Claude Console login already include self-hosting?**

*Question:* I've got a Claude Console account, so I assumed that self-hosted Claude Managed Agents was open to me. All I see is a note about access. What am I missing?

*Answer:* An account isn't sufficient, because self-hosted Claude Managed Agents has to be requested. The request goes to your Anthropic account team.

You may not need to ask, though. If you're a member of a Claude Console organization that has already been given access, sign in at https://platform.claude.com, switch to that organization, and reload the page you were viewing. If none of your organizations has access, contact the account team.